**Decision guide: keeping Claude Code instructions from crowding the context window**

Instructions that Claude Code loads take up context space. Decide where a piece of text belongs by asking who needs it and when.

**Is it a note for human maintainers only?** Put it in a block-level HTML comment in CLAUDE.md, the project's instruction file:

```markdown
<!-- maintainer notes -->
```

Claude Code strips such comments before injecting the file into Claude's context, so they spend no context tokens. Comments inside code blocks are preserved, however, and all comments stay visible when the file is opened directly with the Read tool.

**Is it standing guidance in a larger project?** Split it into several files in the `.claude/rules/` directory. Separate rule files keep instructions modular and easier for teams to maintain.

**Does it matter only for certain files?** Scope the rule to specific file paths. A scoped rule enters context only when Claude works with matching files, which reduces noise and saves context space.

**Is it tied to one kind of task?** Choose a skill rather than a rule. Rules load every session or when matching files are opened. A skill loads only when you invoke it or when Claude determines that it is relevant to your prompt, which suits task-specific instructions that don't need to be in context all the time.

**Does it belong to someone else?** When you work in a large monorepo and other teams' CLAUDE.md files get picked up, skip them with the `claudeMdExcludes` setting.